**Anthropic-defined tools that run on your side**

The Claude API offers two tools for working with a computer: the bash tool, which lets Claude request shell commands, and the text editor tool, which lets Claude request file reads and edits. Anthropic defines both. An ordinary user-defined tool needs a name, a description and a JSON Schema for its inputs, but these two are schema-less. Their input format is already built into the model and cannot be changed, so a declaration holds a `type` and a `name`, and no `input_schema` is sent.

```json
[
  {"type": "bash_20250124", "name": "bash"},
  {"type": "text_editor_20250728", "name": "str_replace_based_edit_tool"}
]
```

The bash declaration is passed as a plain object in Python, TypeScript, Ruby and cURL. The text editor accepts one optional field, `max_characters`, which limits how much output its `view` command produces.

Although Anthropic defines these tools, Anthropic does not run them. They are client-executed, and each call follows three steps:

1. Claude's response contains a `tool_use` block describing the action.
2. Your code carries out that action locally.
3. Your next request carries a `tool_result` block with the outcome.

Two responsibilities follow from this arrangement. The first is state. The API is stateless, so the shell session that bash commands run in, and the filesystem that the editor changes, must be kept by your application from one turn to the next.

The second is isolation. No Anthropic-hosted sandbox stands behind client-side tools. If Claude's shell commands are to run inside a container or a virtual machine, you provide and host that container or virtual machine yourself.